**Q: We need about 40 seats of Claude for Nonprofits. Presumably we have to go through Anthropic's sales team to prove that we're a nonprofit?**

Not at that size. Verification for Claude for Nonprofits depends on the plan, and 40 seats fits the Team plan, which goes up to 150 seats. Team plan customers complete a quick check of about 2–3 minutes through Goodstack, Anthropic's verification partner. Once the organization is approved, an email arrives for finishing setup, and the discount is already applied. The sales route is for Enterprise customers, who are verified directly by Anthropic's nonprofit sales team as part of the sales process.